From the new projects experience and Claude Tag to Claude in Chrome, Claude Science, Claude Code and Cowork, the conversations that users run in Claude apps and agents can be read by compliance reviewers as transcripts. The same goes for Claude for Microsoft 365 and the Claude add-ins for Google Docs, Google Sheets, and Google Slides. Reviewers get them through the Compliance API session endpoints. Access is restricted to Claude Enterprise organizations, and several of these products have beta coverage.